**Delta streaming for Managed Agents events and threads in TypeScript**

Streaming deltas from Claude Managed Agents reached the Anthropic TypeScript SDK in two steps. Events came first, on 2026-06-30 in 0.109.0, and threads came on 2026-07-22 in 0.113.0. The June release also let developers override agents, paginate in reverse, scope vault credential injection, and work with webhook events for agents and deployments. Model effort and initial session events belong to the July release, 0.113.0.